**Identifying a 403 from a federation issuer update**

When a request to change a federation issuer (an external OIDC identity provider trusted by the organization) fails in the Claude API with HTTP 403, the response body can carry a specific code. Client code finds it at `error.details.error_code`. The general HTTP errors that apply to every method remain possible too. For the Update Federation Issuer endpoint, the specific code paired with status 403 is `sandbox_egress_restricted`.